**Q:** How deep does object navigation go in the Zoom Video SDK, and what are the longest chains used for?

**A:** The maximum depth is 5. The singleton hierarchy guide for Windows, part of the Zoom plugin in Anthropic's knowledge-work-plugins repository, lists three deepest paths, each starting from the root object `IZoomVideoSDK`:

- Enumerating cameras: `IZoomVideoSDK` → `getVideoHelper()` → `getCameraList()` → `IZoomVideoSDKCameraDevice` → `getDeviceId()`.
- Getting raw self video: `IZoomVideoSDK` → `getSessionInfo()` → `getMyself()` → `GetVideoPipe()` → `subscribe(delegate)`.
- Displaying remote video: `IZoomVideoSDK` → `getSessionInfo()` → `getRemoteUsers()` → `user->GetVideoCanvas()` → `subscribeWithView()`.

The camera path runs through a helper. The two video paths run through the session and then a user object.